**Compatibility table: models and platforms for programmatic tool calling**

Programmatic tool calling, in which Claude calls a developer's tools from code running in a code execution container, works with the model IDs below. It needs the code execution tool at version `code_execution_20260120` or later.

| Family | Supported model IDs |
|---|---|
| Fable | claude-fable-5-2, claude-fable-5-1, claude-fable-5 |
| Mythos | claude-mythos-5-2, claude-mythos-5-1, claude-mythos-5, claude-mythos-preview |
| Opus | claude-opus-5-6, claude-opus-5-5, claude-opus-5, claude-opus-4-8, claude-opus-4-7, claude-opus-4-6, claude-opus-4-5-20251101 |
| Sonnet | claude-sonnet-5-6, claude-sonnet-5-5, claude-sonnet-5, claude-sonnet-4-6 |
| Haiku | claude-haiku-5-5 |

**Reading the Haiku row.** The supported Haiku model is claude-haiku-5-5. Claude Haiku 4.5 is absent because it does not support programmatic tool calling, although it does accept `code_execution_20260120` and later tool versions.

**Checking from code.** An application that lets users pick a model can look up support ahead of time. The Models API reports a `capabilities.code_execution.supported` value for a model, and reading it shows whether programmatic tool calling is supported before any request goes out.

**Platforms.** The feature is stable on four platforms: the Claude API, Claude Platform on AWS, Claude Models on Google Cloud (Anthropic managed), and Microsoft Foundry (hosted on Anthropic).

**Data retention.** Programmatic tool calling is not eligible for zero data retention (ZDR). It is built on code execution containers, and data is retained for up to 30 days.